Beyond license compatibility, the outbound check of the `/oss-review` skill in Anthropic's claude-for-legal ip-legal plugin confirms five things before code is open-sourced. The LICENSE file must be present and correct. A NOTICE file must be present and list required attributions (Apache-2.0 and others). Third-party license texts must be bundled where required. The repo history must contain no proprietary or confidential code, customer data or embedded credentials. The project name must be checked against trademark and brand policy, which is separate from the copyright license.